A museum's digital coordinator, Hana, needs five screens for a membership sign-up. She used to paste screenshots into a slide deck and flip back and forth to see how one screen led to the next, and she wonders whether mockups from Claude would be just as scattered.

In Claude Design, they share one surface. When Hana asks for the set of screens, the design opens beside the conversation on a canvas, which she can pan and zoom. Each screen sits on its own artboard, a separate frame on that canvas. She can zoom in on the payment screen to read its labels, then pan over to the confirmation screen, while the conversation with Claude stays next to the canvas for her next request.